If a plugin sits in a subfolder of its GitHub repository, Anthropic's directory needs to know which folder contains `.claude-plugin/plugin.json`. A developer can type that folder into **Plugin path (optional)**, or paste a link to the folder on a branch into **Repository** so that path and branch are filled in automatically. **Repository** also takes a repository URL or `owner/repo`. Both fields are on the **Source** step of the developer portal at claude.ai/directory/manage.